While writing an internal guide to her company's Claude add-ons, a technical writer reaches the e-signature one. She has already covered the tools for agreements and for reusable forms, but her tally stops at 12 while the full list runs to 14, and she needs the exact names of what she missed.

The two left over in the SignWell plugin are its file tools:

```
file_store
file_validate_text_tags
```

SignWell is listed in the Claude marketplace as a Model Context Protocol (MCP) server that orchestrates SignWell's e-signature workflows, and these are the only tools in it that start with `file_`. One name refers to storing a file and the other to validating text tags. Adding `file_store` and `file_validate_text_tags` to the six document tools and six template tools brings her guide to the full 14.